**Q: We haven't hooked up half our systems yet. I'm assuming Anthropic's Legal Productivity Plugin simply fails if one of its tools isn't available?**

According to the plugin's README, it doesn't. The README says the plugin "gracefully degrades when tools are unavailable -- it will note gaps and suggest manual checks." It also says the plugin works best when connected to your existing tools. When you are ready to add connections, configure them in the `.mcp.json` file. The plugin reaches tools through MCP (Model Context Protocol) servers, and the pre-configured ones include Slack, Box, Egnyte, Atlassian and Microsoft 365.